**How big a ticket is "watermark support"?**

*My PM added "support Anthropic's text watermark" to the sprint and wants an estimate. How much client work is this?*

The watermark itself requires no changes to your Claude API requests or to how you handle responses. Text generated by supported Claude models carries it.

One audit is worth scheduling if you rely on the watermark. On Claude Opus 4.6, Claude Sonnet 4.6, Claude Opus 4.5, Claude Sonnet 4.5, Claude Haiku 4.5, and Claude Opus 3 (model access on request), setting the sampling parameters `temperature`, `top_p`, or `top_k` to non-default values means the output might not carry it. Confirm that your requests to those models omit all three, including any that a framework or client library sets for you.